**Two write-ups of the same Claude API latency study, compared**

Two engineers tested the same Claude API workload, including one lever that raises cost, and each wrote a report.

**The first report** began with a history of experiments and closed on the fastest configuration, which was also the more expensive one. Its "current speed" was a figure the author remembered. A reader could not tell what the other changes achieved with no added spending.

**The second report** followed the standard section order: today's speed, results, what was assumed, where the time goes, what was tried, and what's left with the next step.

Under today's speed it cited the logs. Had no logs existed, the entry would have read "not measured yet", and a timed run would then measure the current speed beside each change.

Its results led with two configurations side by side, because a paid lever had been measured: the best at no more than today's cost, and the best within the cost limit. The first showed the gain available with no money added, and the distance to the second showed what the extra dollars buy. Each listed seconds, quality, cost per task and the number of runs behind it, followed by the contribution of every kept change. A latency target had been set, so the report said whether each configuration met it. If one configuration had been best on both counts, the report would have said so.

The assumptions section recorded scope, the wait and percentile, the quality bar, the cost limit, the platform, and where and when the baseline was measured. The "what was tried" section named each option looked at and its outcome.